**The `configLibrary` directory**

`configLibrary` is the local configuration location of Claude Desktop on third-party (3P). It is a directory, and the in-app configuration window writes to it.

```
configLibrary/
  _meta.json
  <id>.json
```

`_meta.json` records which saved configuration is applied, and every saved configuration has its own `<id>.json` file next to it. API keys in these files are encrypted for the OS user account that saved them, on the condition that the app can use the device's secure storage.